`managed-agents-2026-04-01` is the beta value that goes in `betas` when Python code lists the files of a Claude Managed Agents session. It accompanies `scope_id`, which takes the session's ID. The call surfaces what the agent wrote to `/mnt/session/outputs/`, but `files.data` also contains any input files mounted into the session, so an entry is downloaded only when its `downloadable` attribute is true.

```python
files = client.beta.files.list(
    scope_id=session.id,
    betas=["managed-agents-2026-04-01"],
)
for f in files.data:
    if not f.downloadable:
        continue
    print(f.id)
```